The chat, file, and project endpoints of the Compliance API share their credential with the session endpoints, which return transcripts from Claude apps and agents such as Cowork and Claude Code. All of them use a Compliance Access Key with the `read:compliance_user_data` scope. For a Claude Enterprise integration already built on them, retrieving session transcripts requires no new key, scope, setting, or client update.